**Q: My grouped cost query to the Claude analytics API seems to return only some of the rows. How do I get the rest?**

The beta Get Cost By Dimension endpoint returns its rows across pages. Check `has_more` in the response. When it is true, pass the `next_page` cursor as the `page` parameter and keep every other parameter unchanged:

```bash
curl -G https://api.anthropic.com/v1/organizations/analytics/cost \
    -H 'anthropic-version: 2026-10-21' \
    -H 'anthropic-beta: analytics-usage-cost-2026-08-24' \
    -H "Authorization: Bearer $ANTHROPIC_API_KEY" \
    -d 'starting_at=2026-09-01T00:00:00Z' \
    -d 'group_by[]=model' \
    --data-urlencode "page=$NEXT_PAGE"
```

Here `$NEXT_PAGE` holds the previous response's `next_page`. Repeat until `has_more` is false, at which point `next_page` is null. A cursor can expire after the underlying data refreshes. The request then returns HTTP 410, and you must restart from the first page.